**"We use Bedrock" does not yet identify the PHP class**

Saying that an application gets Claude from Amazon Bedrock leaves one question open: `bedrock-mantle` or `bedrock-runtime`? The second is the one that goes with the `InvokeModel` API. Once the answer is known, the Anthropic PHP SDK has a dedicated class for it. An `InvokeModel` setup on `bedrock-runtime` calls for `Anthropic\Bedrock\Client`, whereas `bedrock-mantle` is served by `Anthropic\Bedrock\MantleClient`.